Executing, paused, or over: a dashboard for Claude Managed Agents (beta) can place any dynamic workflow run in one of these states using a dedicated event for each. Every such event names its run through `workflow_run_id`, and only the one marking the end includes a `result` with the outcome. Execution is signalled by `workflow_run.status_running`, a pause (at the session budget, for instance) by `workflow_run.status_idle`, and the finish by `workflow_run.status_ended`. Around an interrupt, the running and idle events might not be sent.